# Admin note: Claude scheduled tasks on Team and Enterprise plans

Scheduled tasks in Claude Cowork have Claude repeat described work on a schedule. They come with all paid plans, which means Pro, Max, and Ultra as well as Team and Enterprise. This note covers what admins and owners are likely to be asked.

**Legacy interface.** For members whose message box shows **Chat** and **Cowork**, web and mobile access differs by plan. Team plans have scheduled tasks there in beta. Enterprise plans get them there only after an owner enables Cowork.

**Settings behind cloud moves.** A task saved on a member's computer can go to the cloud in two ways: automatically, through Claude Desktop while it is open, or by the member choosing **Move to cloud** from the task's menu. When members report that tasks aren't moving, verify the following:

- **Scheduled tasks** is enabled.
- **Chat and Cowork unified** or **Cowork in the cloud** is enabled too.
- Any custom role involved has the same access.

Settings aren't always the cause. Some tasks stay on the computer, such as those running more than once an hour or using a locally saved project.

**What to tell members about moved tasks.** A task that uses a folder continues to need the member's computer after the move. Its permission mode also no longer holds back most file work: runs can read files in the task's folders, change them, and run commands on them without waiting for anyone to approve. File deletion in those folders is the exception and requires a person's approval.